**Can I point my MCP App's base URI at another origin?**

*I set `baseUriDomains` in the CSP block so the base URI could be my CDN. It has no effect in Claude. Bug?*

It isn't a bug. When an MCP App, an interactive interface shown in a Claude conversation, sets `baseUriDomains` in `_meta.ui.csp`, Claude ignores the field and keeps the base URI on the app's own origin.

To load assets from the CDN, declare that origin in `resourceDomains`, the field for origins that the app loads scripts, styles, images, fonts, media, and web workers from:

```json
{
  "_meta": {
    "ui": {
      "csp": {
        "resourceDomains": ["https://cdn.example.com"]
      }
    }
  }
}
```

This declaration allows the requests to the CDN, while the base URI stays on your app's origin.